**Steering and inspecting stale thinking on the Claude API**

A developer whose app sometimes edits conversation history has two needs on a model with preserved thinking, such as Claude Haiku 5.5. One is to decide the outcome when a returned thinking block no longer matches the content before it, which is a failed prefix check. The other is to see in the response which blocks were affected. The request setting `thinking.block_binding.prefix_mismatch_behavior` serves the first need, and the response array `input_transformations` serves the second. Both are in beta, and both are enabled by sending the header `thinking-binding-controls-2026-08-01`.